The `/validate-data` skill in Anthropic's Data Analyst plugin offers four tips on using it. It advises running the command before any high-stakes presentation or decision, and it notes that even quick analyses benefit from a sanity check. If the validation finds issues, the advice is to fix them and re-validate. It also suggests sharing the validation output alongside the analysis to build stakeholder confidence.